The move from beta to general availability for skills delivered by MCP servers was announced in an entry on the Claude changelog. A skill here is a set of instructions that tells Claude how to do a task well, and an MCP server can supply skills along with its tools. In that announcement the now generally available feature went by the name Skills over MCP.